**Why month-to-date sales can look like a collapse**

Part of a month set beside the whole of the previous month always appears to be a collapse, even when the number is fine. Two remedies exist: make the comparison like-for-like, or label it. A sample line reports USD 21,400 month-to-date through Jul 27 against the prior month's same-day figure of USD 19,800, up 8%. The rule against showing a partial period next to a full one unannounced comes from the output template of report-builder, in Anthropic's small-business plugin, which says the error has panicked owners before.